`completed`, `accepted_risk`, and `control_failed` are the listed values of `status` on Security posture attestation activities in the Activity Feed of Anthropic's Compliance API. They correspond to Completed, Accepted risk, and attested as Failed. `completed` also covers Reviewed, the value used on an information-only control. Because the feed does not record whether a control is automatic, manual, or information-only, it carries no marker that separates those two uses of `completed`.